Marisol sells dental equipment across three states, and her itineraries rarely survive the week. She wanted to arrange the flight, the room and an afternoon tour for a visiting colleague without keeping three booking sites open, and she wanted a way to adjust things when a client moved a meeting.

AUTONOMAD, a travel plugin in the Claude marketplace, is aimed at that problem. Its listing describes it in one line: "Flights, hotels and tours booked in one payment, and changed when plans change, all from Claude". Marisol would add it from its marketplace page with the Add to Claude button, then describe her trip to Claude. One condition applies to the changes she expects: according to the listing, asking Claude to rebook or cancel requires adding AUTONOMAD's Trip Concierge.